A systems administrator at a biotech company wants a quick look at the roles in its Claude Enterprise organization from a terminal, before deciding whether a full integration is worth building.

One curl command against the Claude API's List RBAC Roles endpoint is enough. The RBAC Roles API is available to Claude Enterprise organizations only, a condition his organization meets.

```bash
curl https://api.anthropic.com/v1/organizations/rbac_roles \
    -H 'anthropic-version: 2026-10-21' \
    -H "Authorization: Bearer $ANTHROPIC_API_KEY"
```

The command sends a `GET` request to `/v1/organizations/rbac_roles` with two headers. `anthropic-version` is an optional header for this endpoint, set here to `2026-10-21`. The `Authorization` header carries the key as a Bearer token, read from the `ANTHROPIC_API_KEY` environment variable. With no query parameters, he receives up to 20 roles on the first page.